**Decision Guide: Matching a Task to the Oxylabs Web API Plugin**

This guide pairs common needs with what the Claude marketplace listing states about the Oxylabs Web API plugin, made by Oxylabs.

**You want an answer backed by citations.** The component built for this is `oxylabs-web-research`. It takes a question, searches with the Oxylabs Web API, then reads the pages, and answers from those live web sources with citations.

**You want to run a search or read a particular page.** The `oxylabs-web-api` component covers both. It searches the live web and reads any web page, reaching the Oxylabs Web API by way of its MCP (Model Context Protocol) tools.

**You need results for a specific country.** The plugin offers search results for any country, and both components rank their results for the target country.

**The page you need is rendered with JavaScript.** Such pages are covered. The plugin returns full pages as clean Markdown, a plain-text format, and JavaScript-rendered pages are included. Markdown is the page format for `oxylabs-web-api` and `oxylabs-web-research` alike.

**You are looking up a business.** Company profiles are among the plugin's outputs, next to search results and page content.

**You want to know who stands behind the plugin.** Its developer tier in the marketplace is "Verified". Plugins in that tier come from developers whose identity has been verified by Anthropic.